A builder's materials estimator runs on Claude, and its eval rubric penalizes answers given in square metres even though the customers ask for them. The developer spots this in the baseline and assumes that she has to generate all the answers again.

Leaving the rubric alone is not an option: a wrong rubric or wrong expected value makes every hill-climbing round chase a harness fix for what is really a measurement error. Hill-climbing here is the `/claude-api hillclimb` loop of changing the app and re-scoring it on a fixed eval.

The repair is smaller than she fears. She corrects the rubric, or the ground truth if an expected value is at fault, and re-grades the baseline in place by re-running the judge on the stored transcripts. No model re-run is needed. The re-grade is finished before round 1.